`organization_installation_preference_inherited` turns `false` once the `organization` target of an organization-owned plugin is written in the Claude Enterprise Plugins API, even if the value equals the marketplace's default. Before that write, the plugin holds no organization-wide installation setting of its own and inherits the default. After it, later changes to the default no longer reach the plugin. Removing the setting with `DELETE /v1/organizations/plugins/{plugin_id}/installation_settings/organization` restores inheritance and leaves group settings unaffected.